**Q: So I got as far as having a LlamaIndex `VectorStoreIndex`, with Claude set as the LLM. What sits between the index and actually asking things?**

A query engine, the object that accepts your questions. The Claude Cookbook's Python notebook "RAG pipeline with LlamaIndex" (March 1, 2024), which uses Claude Opus 5.5, creates it by calling `as_query_engine` on the vector index and passing `similarity_top_k=3`:

```python
from llama_index.core import SimpleDirectoryReader, VectorStoreIndex

documents = SimpleDirectoryReader("./data/paul_graham").load_data()
index = VectorStoreIndex.from_documents(documents)
query_engine = index.as_query_engine(similarity_top_k=3)
```

This is the fifth of the notebook's six steps. The last one sends a question through `query_engine.query`.